Priya builds web apps for small clients, and she is tired of opening a second browser window to check a library's current docs every time she asks Claude for code. She wants the documentation to arrive in the conversation itself.

Context7 is a plugin listed in the Claude marketplace that does this. It provides Upstash's Context7 MCP server, an MCP server built for up-to-date documentation lookup. Context7 pulls version-specific documentation and code examples directly from source repositories and places them into the LLM's context. For Priya, that means the model works from documentation that matches a library's current or chosen version, along with real code examples, rather than only from what it remembers. After installing the plugin, she adds "use context7" to a prompt that needs current documentation, and the material is delivered into that prompt.